**`allow` and `deny` on tool call frames**

`allow` on a tool call frame lets the tool calls run, and the response carries on. `deny` halts all of the calls and closes the response with the error a denied prompt would get, `deny_reason` included. Any text that was delivered ahead of the first tool call is not withdrawn. An AI security server for Inference hooks (Claude Enterprise only) needs no separate format here, because tool call frames and file frames accept the verdict body used for prompts.